**"Can we pin the version and keep our tuned values?"**

Not with Claude 4.7 and later models or Claude Mythos Preview. Picture a team that has settled on its own values for some request parameters and plans to postpone adopting Claude API version `2026-10-21` in order to preserve them. If those parameters are `temperature`, `top_p` or `top_k`, the plan fails: earlier versions answer a non-default value with a 400 error when the request goes to one of those models. The team should strip the parameters out and express what it wants in the prompt.